Compliance, legal and finance staff writing code, with the COO doing the same, is how Signy Roland illustrated her claim that "everyone's roles are blurring" at League, where she is AVP of AI Transformation. Slide-making changed too. Preparing for an all-hands once meant setting aside hours or days, but material for the weekly town hall and company conference now arrives carrying League's design system and branding, generated in Claude Design, which ends the hours of deck polishing.